Finance has asked Wei, a platform engineer, to shut down unneeded infrastructure this quarter. His company's Claude apps gateway looks like a candidate, because Claude Desktop is being moved from the cloud provider to Claude Enterprise and the new configuration went out on Tuesday.

He should leave the gateway running for now. Two conditions must both hold before it is retired: every user has migrated, and Claude Code no longer uses the gateway on any computer. Deploying the configuration doesn't satisfy the first one, since a user's work migrates when that person signs in to Claude Enterprise on the same computer. Colleagues on leave haven't done that yet. The second condition takes its own step in Claude Code's managed settings, which is how Wei stops Claude Code from using the gateway.